Marta maintains firmware for a line of greenhouse sensors. She has just cloned a colleague's repository onto a new laptop and wants a thorough bug hunt from her shell. Her command stops with a yes-or-no question about the directory, and she isn't sure what she would be agreeing to.

She ran `claude ultrareview`, the Claude Code subcommand that starts ultrareview, a research preview multi-agent code review that runs in a cloud sandbox. In a folder that isn't trusted yet, the subcommand asks:

```text
Trust <folder>? [y/N]
```

Typing `y` trusts the folder. Marta should answer `y` only if she trusts the code inside, since git and Claude Code can then run programs named in the folder's git configuration and project settings. If she answers `n`, presses Enter, or presses Ctrl-C at that question, the subcommand exits with code 1.